`docker-compose.yaml` is where you change `--token-version` to rotate the token of a Claude Platform MCP tunnel (research preview) with programmatic access. Find the argument in the `setup` service command and increment its integer, for example from `--token-version=1` to `--token-version=2`. Editing the file, as opposed to passing the value on the command line, makes the new number persist for future runs of the setup component. Leave the number as it was and the setup binary refuses to rotate.